**Can Zoom Probe SDK report field names differ, and could that affect code that parses the report?**

Yes. The Zoom plugin for Claude, a partner-built plugin in Anthropic's knowledge-work-plugins repository, warns in its Probe SDK versioning reference that field naming in the report object drifts. It names two pairs: `basicInfo` versus `basicInfoEntries`, and `supportedFeatures` versus `featureEntries`. Code that reads one name may meet the other. The reference's safe upgrade checklist includes a matching step, "Validate report schema adapter and downstream consumers", so when you upgrade, test both the layer that adapts the report's shape and everything that uses its output.